A DevOps contractor is merging limit data from a dozen workspaces of a healthcare scheduling company into one report. He has been matching rows by their display names, and once the rows are pooled he loses track of which workspace each came from.

Entries returned by List Workspace Rate Limits (`GET /v1/organizations/workspaces/{workspace_id}/rate_limits`), a beta endpoint of the Claude API, carry two identifiers suited to this. `rate_limit_id` is the `id` of the organization's RateLimit entry that the workspace entry applies to, which ties the row to its organization-level counterpart. `workspace_id` is the ID of the workspace that the entry applies to. In each entry of the `data` array they appear like this, shown with placeholder values and the other fields left out:

```json
{
  "rate_limit_id": "rate_limit_id",
  "type": "workspace_rate_limit",
  "workspace_id": "workspace_id"
}
```

He can group the pooled rows by `rate_limit_id` and label each one by `workspace_id`.